A bundle in Claude Tag holds connectors and applies nowhere until an admin adds places to it. That makes a new bundle the way to restrict an Amplitude key pair before any channel can use it. A saved credential works with every HTTP method, and the first Amplitude credential added on the **Claude's connectors** tab is on in every workspace and channel as soon as it is saved. To create the bundle, go to **Organization settings > Claude Tag > Bundles**, click **Add**, enter a name such as `Amplitude`, and click **Create**.